Staffing estimates for a new review team at a warehouse-robotics software firm count all twelve clients. The firm offers Enterprise Frontier Safeguards (EFS), holds the storage bucket for eight of those clients, and lets four hold their own.

The estimate should cover eight, because responsibility for reviewing EFS Safety Cases follows the bucket. Where the firm holds a client's bucket, the firm's team reviews that client's Safety Cases, following the Review Safety Cases procedure.

Each of the four clients with its own bucket reviews its own Safety Cases. The firm can't respond to those cases, so an internal tool has no use for a respond action on them. The firm does remain the contact for all twelve clients' Safety Case matters, including those four.